Halfway through a kitchen remodel chat, a home-renovation agent needs a cabinet-pricing function whose definition comes from whichever supplier the homeowner has just chosen. The developer currently restarts the conversation with a new tool list.

Mid-conversation tool changes remove the restart, and two betas enable them. `mid-conversation-tool-changes-2026-07-01` changes tools by reference. `inline-tools-2026-09-15` changes them by value or by reference, on the Claude API, Claude Platform on AWS, Claude Models on Google Cloud (Anthropic managed) and Microsoft Foundry. Passing the supplier's definition by value calls for the second one.

The feature as a whole is in beta on the Claude API, Claude Platform on AWS, Amazon Bedrock, Vertex AI and Foundry, though per the docs it does not work through Bedrock's InvokeModel API. It needs a model that accepts mid-conversation system messages, such as Claude Opus 5.5, and Claude Sonnet 5 is excluded.